Two colleagues compare projects over lunch. One is moving a codebase from C++11 to C++20, and the other is rewriting COBOL in Java. Both wonder whether their old tests can prove the new code correct.

Anthropic's article "How to prepare for AI-driven code modernization projects" gives them different answers about the certificate, the conditions each change must meet. The first project is an uplift, a same-stack version bump. Parity is checked against the original codebase, and the original test suite can be the core of the certificate.

The second is a transform, a cross-stack rewrite that keeps behavior fixed. Parity is also against the original codebase, but the original test suite rarely runs on the new stack. Replay of production traffic, differential testing between old and new, and a prod-parallel deployment do most of the work instead.